**Is there another bill or another login?**

Dev is a freelance grant consultant who already pays for a Claude plan. He wants to look up foundations from inside his conversations, but he has held off because he assumes it means a second subscription and a new account to manage.

For basic search, the Candid connector needs neither. The connector, which gives Claude access to Candid's data on 1.9M+ nonprofits and foundations, is available to all paid Claude plan users. Basic search is free on every paid plan and requires no separate Candid account.

Dev should keep two limits in mind. Some advanced features may require additional authentication, and the connector is in beta with core functionality available. He can enable it under Settings > Connectors by selecting Browse connectors and searching for Candid.